# How to inspect a Claude Code plugin before installing it

A Claude Code plugin can execute arbitrary code on your machine with your user privileges. Plugins are installed from a marketplace, the catalog that Claude Code fetches them from. These four steps show where a plugin comes from and what it adds.

**1. Find out where the marketplace came from.** In your shell, run:

```bash
claude plugin marketplace list
```

The output gives the source that each marketplace was added from, such as a GitHub repository or a directory.

**2. Open the details pane.** Inside a Claude Code session, run `/plugin` and select the plugin. Under **Will install**, the pane lists the plugin's commands, agents, skills, hooks, and MCP and LSP servers. A hook is a shell command that runs at a point in Claude Code's lifecycle. This list tells you that a hook exists, but not what it runs.

**3. Read the plugin's files.** Below the install options, choose **Open homepage** or **View on GitHub**. When neither link is offered, open the marketplace repository from step 1. Find the plugin's directory and read:

- `hooks/hooks.json`, for the command behind each hook
- `.mcp.json`, for each server's command or URL
- every file in `bin/`

**4. Print an inventory from a clone.** Clone the repository that holds the plugin's directory, then run this in your shell:

```bash
claude --plugin-dir <plugin directory> plugin details <plugin name>
```

No session starts. The command reads the plugin's files and prints a `Component inventory` covering skills and commands, agents, hooks with each hook's event, and MCP and LSP servers.